**MCP server not working. Where do I even start?**

*Something's wrong with my Model Context Protocol (MCP) server and I have no idea what. Before I go post somewhere for help, what should I try myself?*

Run through four first steps:

1. **Check the server logs.** If your client is Claude Desktop on macOS, its MCP logs are the `mcp*.log` files in `~/Library/Logs/Claude`.
2. **Test with the MCP Inspector**, the interactive testing UI that connects to stdio or Streamable HTTP servers and lets you invoke tools, prompts, and resources.
3. **Review the configuration.** Invalid JSON syntax, missing required fields, and type mismatches are common startup problems.
4. **Verify the environment.** Servers launched over stdio automatically inherit only a limited, platform-dependent subset of environment variables.